A DevOps engineer keeps several sets of Anthropic credentials on one laptop. He tries logging in to Claude Code with his Claude Console account and no API key, and Claude Code refuses the sign-in.

The keyless Console sign-in (Claude Code v2.1.242 or later) stores its OAuth token as an Anthropic profile instead of a stored API key. Claude Code writes the profile named by `ANTHROPIC_PROFILE`, or the active profile, or `default`. If that target is a federation profile, Claude Code refuses the sign-in instead of overwriting it.

In his case, `ANTHROPIC_PROFILE` names a federation profile, so the refusal left that profile intact. He changes `ANTHROPIC_PROFILE` to name a profile that isn't a federation profile and unsets `ANTHROPIC_API_KEY`. Then he runs `/login`, chooses the Anthropic Console account, and picks **Sign in with your Console account**.